Claude in Chrome keeps the user as approver in several of Anthropic's example uses. In Google Drive, Claude creates a folder structure, moves files and flags duplicates and old files, and the user approves the changes. For sales calls, it matches calendar attendees to Salesforce contacts and drafts activity logs, which the user approves before anything is created. In the inbox, it lists marketing emails, newsletters and automated notifications for review before bulk deletion.